**When a desktop agent assumes its actions worked**

An agent may click or type and then continue without looking at whether the action had its intended effect. The remedy is a four-part instruction: capture a screenshot after every step, describe in one sentence what it shows and whether the step worked, try again if it failed, and advance only once success is confirmed. This unverified progress sometimes appears in Claude models, including Claude Opus 5.5, when they use the computer use tool on the Claude API, and adding the instruction to the prompt heads it off.